**Reading the model and context window size from a Claude Code hook**

A tool, permission or Stop hook in Claude Code sometimes needs to know the model or the size of the context window. Both values became part of the data passed to these hooks with version 2.1.345, released on December 10, 2026. The size is found under `context_window.context_window_size`, and the model is in the field named `model`.